`sessions.create()` is the Claude Managed Agents call that sets up a session, meaning one run of an agent, and it is the point at which credentials bind. Since binding happens at session setup, the earlier design work does not depend on having credentials in hand. The agent config and the environment config can both be drafted before any credential is collected.